**I save the signing algorithm on each user's row at first login and verify their refreshed ID tokens against it. Since we changed the setting, long-time users fail verification. What gives?**

The algorithm belongs to the app, not to the individual sign-in. With signing in with Claude (a Beta Service), ID tokens use ES256 unless the app is switched to RS256 in the Claude Console, and a refresh follows that same setting. Once a switch takes effect, a refresh returns an ID token signed with the new algorithm, even for people who signed in before the change.

Drop the per-user value and verify against the algorithm that your app is set to. Accept only that one, except during a switch.